# Raw Recording and Raw Streaming in the Zoom Meeting SDK: a comparison

The Zoom partner-built plugin in Anthropic's knowledge-work-plugins GitHub repository includes a guide to capturing raw data from Zoom meetings with the Windows Meeting SDK. The SDK delivers raw video in YUV420 format, also called I420, and raw audio in PCM format.

According to that guide, the SDK has two ways to reach this data, Raw Recording and Raw Streaming. Both give the same access to YUV420 video and PCM audio. They differ in the permission that unlocks them and in what participants are told.

| | Raw Recording | Raw Streaming |
|---|---|---|
| Permission source | Local recording permission | Live streaming permission |
| Consent dialog | "recording" | "streaming" |
| Raw data | YUV420 video, PCM audio | YUV420 video, PCM audio |

Two further differences affect the meeting itself. Raw Recording turns off local `.mp4` recording for the SDK user, though the host can still record to the cloud. Under Raw Streaming, other participants see a "live streaming" notification in place of a "recording" one.

Each capability also has a minimum SDK version:

| Capability | SDK version |
|---|---|
| Raw recording | 5.9.0+ |
| Raw streaming by the host | 5.11.0+ |
| Raw streaming by a non-host | 5.12.8+ |
| Requesting local recording permission | 5.13.5+ |

An app on SDK 5.11.0, for instance, meets the requirement for raw recording and for raw streaming as host. It falls short of the versions needed to stream as a non-host or to request local recording permission.